**Q: How does the closing-checklist skill decide that a blocking item is "at risk"?**

It compares the time remaining with the time the item needs. The closing-checklist skill in Anthropic's claude-for-legal corporate-legal plugin tells Claude to estimate a time-to-complete for each blocking item and to treat the item as at risk when this holds:

```
(due date - today) < estimated time
```

Take a consent estimated at 30 days. If its due date is 20 days away, 20 is less than 30, so it is at risk. A good-standing certificate estimated at 2 days and due in 20 days is not. At-risk items go at the top of every status report.